**`SKILL.md` in an Agent Skill**

`SKILL.md` is the one file that every Agent Skill must have. In the Agent Skills format, an open format for extending AI agents with specialized knowledge and workflows, a skill is at its core a folder that contains this file. The smallest possible layout looks like this:

```
my-skill/SKILL.md
```

Scripts, reference materials, templates and other resources may sit alongside it, but all of those are optional.